**Q: Can Claude write a little program that runs my tools in sequence, rather than asking me for each call separately? And who would execute it?**

It can, through a Claude Platform feature called programmatic tool calling. Claude writes a single code block that covers the whole sequence of tool calls, and Anthropic's code execution sandbox runs that code.

The benefit is fewer `tool_result` roundtrips. A roundtrip is one exchange in which Claude emits a `tool_use` block and the tool's output comes back in a `tool_result` block. Collapsing the sequence into one script removes those repeated exchanges.

Programmatic tool calling fits chains of tool calls that can run as a single script, such as fetching a record, looking up a related item, and then computing a total from both.